**Q: What happens in Claude Desktop on Claude Platform on AWS when the Manual-mode review comes back with nothing for a shell command? Blocked, allowed, or can I force a confirmation?**

Your `builtinToolPolicy` setting makes the decision. This concerns Claude Desktop 19.39161.1 or later, where Claude-tab sessions in **Manual** mode ask the inference provider to review Claude's shell commands.

With the default policy, a command with no verdict runs. There is one exception: Claude can refuse the command if something in the request's content kept the review from happening, such as a request that was too long.

To force a confirmation, set `Bash` to `"ask"` in `builtinToolPolicy`. Claude then asks the user before running a command that got no verdict.